**Which webhook fires when an end customer finishes linking in Anthropic's Verification Portal? I can't find the event name.**

You can't find it because Anthropic doesn't notify you when an end customer links a user profile (their identifier on your Claude Platform requests) to their own Anthropic organization. Polling for the link won't work either, since the user profile has no field recording that it's linked.

The end customer can confirm it: the linked user profile appears under **Linked accounts** in the portal. On your side, you can read something different, namely which programs apply. Retrieve the user profile and check `programs`, where a `status` of `active` means the program applies to that profile. Also have your interface ask customers to come back when they finish, because the portal doesn't return them to your product.